**I saved the customer's Claude refresh token as a fixed config value. Good for the year?**

It's good for one refresh. In Claude Platform OAuth, a beta service, every refresh token is single use: the refresh response contains a new `refresh_token` that supersedes the one you submitted, so your storage must be updated each time.

Send the refresh to `https://auth.claude.com/v1/oauth/token`:

```json
{
  "grant_type": "refresh_token",
  "refresh_token": "<latest refresh token>",
  "client_id": "<client ID>",
  "client_assertion_type": "urn:ietf:params:oauth:client-assertion-type:jwt-bearer",
  "client_assertion": "<JWT>"
}
```

The last three fields are client authentication, where the assertion is a JWT from your identity provider. On a `billing:attribution` connection (one that bills a customer's Claude organization), leave `scope` out of the refresh, since sending it isn't allowed.